**What fields does a single remembered fact need in a commerce agent's memory store?**

Four, in the design from Anthropic's "A guide to the anatomy of effective commerce agents." Each fact is a small typed record made of a key, a short value, a category, and the session it came from. The guide's example keys are `shoe_size`, `default_store` and `preferred_report_cadence`. Keys arrive in two ways. You decide some of them up front, and every user gets those. The rest are discovered by the extractor, an agent in a separate thread or process that reads the conversation and creates, updates or deletes facts in the store.